Java plugs in a backend and C# instantiates a dedicated class: that is how each language reaches the Claude API that Anthropic operates through a Google Cloud project. In C#, run `dotnet add package Anthropic.GoogleCloud`, add `using Anthropic.GoogleCloud;`, and create `new AnthropicGoogleCloudClient()`. In Java, declare `com.anthropic:anthropic-java` together with `com.anthropic:anthropic-java-google-cloud`, keep the pair on one latest version, and build with `AnthropicOkHttpClient.builder().backend(GoogleCloudBackend.fromEnv()).build()`, taking the backend from `com.anthropic.googlecloud.backends`. The results are the beta clients for Claude Models on Google Cloud (Anthropic managed).